"Confirm Integration Surface" is the first check in the Zoom plugin's Video SDK Android runbook, from Anthropic's `anthropics/knowledge-work-plugins` repository. It asks the developer to confirm that the integration is a Video SDK custom session flow for Android, not Meeting SDK. It also asks for verification that the UI and state are driven by session events rather than meeting semantics. For wrapper platforms the step adds a further requirement: synchronization checks on the JS/native bridge.